**Bounding a user activity range**

To cover all of March 2026 in a Claude Enterprise activity rollup, start on 2026-03-01 and end on 2026-04-01, since the end day is excluded. The end may not pass today or sit more than 366 days beyond the start. If no end is given, today is used, fixed at the moment the first page is served so that later pages share the same window. The parameter is `ending_date`, accepted only alongside `starting_date` on the Claude API's beta List User Activity endpoint, `GET /v1/organizations/analytics/users`, called with a `read:analytics` key.